**Q: Belt and suspenders: I send `between_tools` to Claude Sonnet 5.5 and also tell it in the prompt to skip its reasoning. Any harm in doubling up?**

Yes, take the instruction out. With `thinking: {"type": "between_tools"}`, any prompt text telling Claude Sonnet 5.5 not to think makes it more likely that the model writes internal XML tags in its visible output.

The setting already does what you want. It runs the model without up-front thinking and is the lowest thinking setting on Claude Sonnet 5.5, accepted at `high` effort or below. When you adopt it, search your prompts for wording that forbids thinking and delete each instance.